**Will the Claude API warn me if my system prompt conflicts with citations?**

*Our shared system prompt ends with "Return only a JSON object, no other text." I just enabled citations on the documents for `claude-opus-5-6`, and nothing errored, so I guess we're fine?*

A successful request doesn't show that. The Claude API accepts a JSON-only instruction alongside citations, whether it sits in the system prompt or a user message, but the response might contain few citations or none. This differs from structured outputs (`output_config.format`), which produce a 400 error when combined with citations.

Remove that sentence for cited requests. If you need structured data, ask for one line per field in the form "field: value" with the document cited for each line, then parse those lines in your code.